Two teams at a logistics company share one question: how do we tell the server how long we will be listening? Tomás runs a debugging session that ends before lunch. Hana operates a platform tenant that holds many subscriptions permanently.

Both use `ttlMs` on `events/subscribe`, the webhook registration call in the MCP Events Extension (SEP-3415, 2026-10-05). It is an optional, nullable integer that suggests the subscription's lifetime in milliseconds. Tomás should suggest minutes. Hana can suggest days or more, so she isn't forced onto a refresh cadence the server invented.

```jsonc
"ttlMs": 600000    // suggest ten minutes
"ttlMs": 259200000 // suggest three days
"ttlMs": null      // request no expiry
```

Leaving the field out is different from sending `null`: omission means "server default", while an explicit `null` requests no expiry. Each value is a suggestion, and the server's `refreshBefore` is the grant.